Tomás, a freelance web developer, has to catch a train in ten minutes. His habit has been to carry his laptop half open through the station so that Claude's refactoring job isn't interrupted.

He can drop that habit by running the job as a Claude Code cloud session, which is a Claude Code session that runs on cloud infrastructure. It keeps running after he closes the laptop. He can check on it or steer it from any device, such as his phone with the Claude mobile app.

From his repository, he starts the session in the terminal:

```bash
claude --cloud "Refactor the checkout form validation"
```

The cloud VM clones the current directory's GitHub remote at the current branch, so Tomás pushes his local commits first. He needs a Pro, Max, Ultra, or Team plan, or an Enterprise seat that includes Claude Code.